`scripts/bootstrap.sh` is the setup script of Anthropic's "Agents that remember" workshop. It downloads the preview `ant` command-line tool to `./ant`, then creates an agent and an environment in the workspace, or reuses existing ones, and creates three seeded historical sessions. The resulting IDs are written to `.bootstrap-vars`. Sourcing that file sets PATH, AGENT, ENV and HIST1/2/3:

```bash
./scripts/bootstrap.sh
source .bootstrap-vars        # sets PATH, AGENT, ENV, HIST1/2/3
```